A computer science student has just cloned Anthropic's Java client library to make a first open-source contribution. He has a folder full of modules and no idea which command fetches what they need and compiles them.

The anthropics/anthropic-sdk-java repository, home of the Anthropic SDK for Java, uses Gradle as its build tool. Its CONTRIBUTING.md gives a single command for setting up the repository:

```sh
$ ./gradlew build
```

That command does two jobs. It installs all the required dependencies, which are the other libraries the code relies on, and it builds the project. The student therefore has no separate installation step to run first, and can type the one command and then start working on his change.